**I set `body { background: white; }` in my MCP App out of habit. Is that a problem in Claude?**

Yes, if you want the widget to blend in. Claude keeps the frames around an MCP App transparent, but any opaque background on `<html>` or `<body>` hides the chat surface behind it, so that white rule turns your widget into a visible box. The rule applies to both elements: an opaque `<html>` blocks the conversation just as an opaque `<body>` does. Set both to `transparent` explicitly:

```css
html,
body {
  margin: 0;
  background: transparent;
}
```

A transparent body is one part of letting the host background through. Also declare `color-scheme` in the document head and set `prefersBorder: false` on the UI resource.